**Getting a 404 creating an organization webhook with the Anthropic Terraform provider. Why?**

The `anthropic_beta_organization_webhook` resource in the Anthropic Terraform provider needs an organization-level credential, so confirm first that Terraform is using one. The documentation names two conditions under which the API answers with a 404. One is that Anthropic has not enabled the feature for your organization. The other is that your `org:admin` token is tied to a workspace other than the default one. Check which workspace the token belongs to, and check whether your organization has the feature turned on.